**Actions, data and saved messages on an MCP server**

Developers who want Claude to do something or retrieve data add a tool to their MCP server. When the goal is to make a piece of data available, a document for instance, the matching feature is a resource. A message stored for reuse is called a prompt. These three, tools, resources and prompts, are what one MCP server can hold, so a server is not limited to tools. Support varies by app: resources and prompts work in the Claude app and Claude Code but currently not through the beta MCP connector in the Claude API.